**How do I see which external keys my organization has set up through the Claude API?**

Call the List External Keys endpoint, which belongs to the beta organization endpoints of the Claude API. It is a GET request to `/v1/organizations/external_keys`, and it returns the external key configs in the caller's organization, meaning the organization that is making the request. On the Claude API, the path takes no organization ID.

```bash
curl https://api.anthropic.com/v1/organizations/external_keys \
    -H 'anthropic-version: 2026-10-21' \
    -H "Authorization: Bearer $ANTHROPIC_API_KEY"
```

The configs come back in the `data` array of the response. Results are paginated, so check `next_page` as well: when it is not null, more external key configs remain to be fetched.